Before a Claude Platform workspace starts using your own encryption key, check both the key and the workspace's data retention setting, because one step commits you to the key and locks that setting. That step is attaching a customer-managed encryption key (CMEK). Once it's done, you can neither take the key off nor put another in its place. Its protection covers data written after it takes effect. Claude Enterprise customers perform the same irreversible step by adding the key to their organization, while the retention lock applies to Claude Platform.